**Could a big Managed Agents workflow run eat into the rate limits that our customer-facing chatbot relies on?**

It can, when both use the same model in the same organization. In Claude Managed Agents (beta), a workflow run executes an agent-written program whose agents work in session threads. The model requests from those threads count toward your Messages API rate limits for the model each thread uses, along with your other traffic. A run can have up to 64 threads working at once, a number the API doesn't guarantee, so the added load can be considerable.

You have two remedies: leave room for a run within those limits, or request higher limits. Check each model that the run's threads use.